Having built the invoice-matching agent herself, a developer at a construction-materials supplier assumed she could switch it back on. It had been stopped overnight on the company's self-hosted Claude Managed Agents server by risk detection, the feature that reviews agent sessions and can pause agents automatically. She isn't an administrator, and she can't resume it.

That is the intended rule. When risk detection or an administrator paused an agent, only an administrator can resume it, and anyone else has to ask one. She sends the agent's name to an administrator, who uses **Resume** on the agent's page. One warning applies afterward: if the agent still meets the automatic pause rule, the next check can pause it again. If the page has no **Resume**, risk detection might be off on the server.